A cycling team's analytics group owns two tools: a race-scouting agent hosted on Claude Managed Agents, and a homemade script on Claude Fable 5.1 that swaps its instructions when a coach changes topic. The lead wonders which one could break on Claude Fable 5.2.

The deciding question is what builds the requests. Claude Fable 5.2 and Claude Mythos 5.2 return a 400 error when a request fails the prefix check, which tests whether anything before a thinking block was altered. When Claude Managed Agents, Claude Code, claude.ai, or the Claude Agent SDK constructs the requests, nothing changes, so the scouting agent is clear.

The script edits `system` mid-conversation, so it needs testing before the switch. The same goes for any self-built code, on Claude Fable 5.1 or Claude Mythos 5.1, that alters the system prompt, tools, or history.